Restaurant managers build rotas in a shift-scheduling app, where Claude drafts a schedule from chosen options plus an "anything else?" comment. The engineers have argued for days about whether that comment amounts to giving Claude instructions, and the plan to offer Enterprise Frontier Safeguards (EFS) is waiting on the outcome.

Unclear cases have a defined route. When you can't tell whether an offering is promptable (open-ended instructions and output) or non-promptable (one or both reliably limited), contact your Anthropic account team before going live. The message should describe three things: what end customers can enter, what they see, and how the limit is enforced. Here that covers the options and comment field, the drafted schedule, and whatever the app does to hold its limits.

Until the account team answers, treat the offering as promptable. For planning, that means each restaurant must be eligible for EFS when first served with it.